**`ANTHROPIC_BEDROCK_BASE_URL` in managed settings beside the Enterprise Admin Console**

`ANTHROPIC_BEDROCK_BASE_URL` is one way a computer's managed settings give Claude Code a private provider address, such as a VPC endpoint. When Claude Code in the terminal uses the organization's Enterprise Admin Console connection (the provider settings on the console's **Connection** page), that connection overrides the variable. If the provider's base URL field on that page is empty, requests go to the provider's default address. Entering the private address in the field, for example **Bedrock base URL**, keeps it in use for both Claude Desktop and Claude Code.